"Which failures has the library already tried again by the time we see them?" a reviewer asks on a pull request for a tractor-manual question-answering service written in Go.

With the Anthropic Go SDK, the answer depends on the method. For most of them, including `client.Messages.New()`, the SDK retries these failures, twice by default:

- connection errors and timeouts
- 408 Request Timeout
- 409 Conflict
- 429 Too Many Requests
- 5xx server errors

An `x-should-retry` response header, when present, decides in place of the status.

Some create methods, such as `client.Beta.Agents.New()`, follow a narrower rule so that no duplicate resource appears. They retry only after a 429 or when the SDK could not connect and never sent the request. After a server error, or a connection that dropped or timed out once the request was sent, check whether the resource exists before calling again.